A reviewer looking for the text of administrators' past questions, Claude's replies, or the deployment data read for them won't find it logged or kept by the Claude for Government service. For the admin portal's Ask Claude panel, the service notes only the asker, the time, the categories of data read, and counts like token usage. This describes the service itself; Anthropic's retention from model requests is addressed separately, under the Data storage and retention topic.